**A long session that doesn't need babysitting**

Tom is migrating a mobile app's screens to a new layout system, and the job will take most of the day. Out of habit, he stops every hour, writes a summary in a scratch file and starts over, afraid the conversation will grow too long to continue.

Claude Code makes that routine unnecessary through automatic compaction. The context window is the limited space that holds the conversation, and Claude Code compacts the conversation automatically before that window fills. A long session keeps going without the user managing it.

Tom doesn't need to configure this, because compaction is among the defaults that work in a fresh Claude Code session. He can keep prompting screen after screen in the same session and leave the compacting to Claude Code.